# Checklist: before using Anthropic's first-party API with PHI

Anthropic's first-party API, also called the 1P API, is one of the HIPAA-ready services that its Business Associate Agreement (BAA) covers. Claude in Microsoft Foundry and Enterprise plans are other examples. This checklist is for the 1P API and protected health information (PHI).

- [ ] **The BAA is signed by the right person.** The organization's Primary Owner is the one who signs it.
- [ ] **Anthropic has turned the capability on.** Signing is the first of two steps. Afterward, the Primary Owner reaches out to the organization's Anthropic contact or to the Sales team to have use with PHI enabled.
- [ ] **Each API feature in the integration is eligible.** The BAA does not cover every API feature. Compare the features in use with the Implementation Guide for the HIPAA-ready offering, which holds the full list of eligible and non-eligible ones.
- [ ] **The team knows about the restrictions that come with the agreement.** Customers of Anthropic's HIPAA-ready services are subject to certain configuration requirements and to limitations on the features and integrations available to them.
- [ ] **Retention settings match the chosen model.** Models that Anthropic classes as Covered Models require 30-day data retention. If zero data retention (ZDR) is enabled, they aren't available unless Anthropic has expressly authorized it for the organization.